**Tool versions added to the Anthropic TypeScript SDK in 2025**

These tools were added to the Anthropic TypeScript SDK (`anthropic-sdk-typescript`) between May and September 2025:

- Web search: version 0.50.0 (2025-05-09). Version 0.41.0 (2025-05-07) had listed the same addition.
- `text_editor_20250429`: version 0.53.0 (2025-06-04).
- `text_editor_20250728`: version 0.58.0 (2025-08-05).
- `code-execution-2025-08-26`: version 0.61.0 (2025-09-02).
- `web_fetch_20250910`: version 0.62.0 (2025-09-10).